**Code review: a chart-reading research agent on the Claude Agent SDK (Python)**

The submitted options are meant for a `ClaudeSDKClient` that reads chart images and researches them on the web:

```python
options = ClaudeAgentOptions(
    model="claude-opus-5-5",
    cwd="research_agent",
    allowed_tools=["WebSearch", "Read"],
    setting_sources=[],
)
```

**Comment 1: the message buffer is left at its default.** With `max_buffer_size` omitted, the limit is 1MB (1,048,576 bytes), and images or large data can go past it. The failure reads "Fatal error in message reader: Failed to decode JSON: JSON message exceeded maximum buffer size of 1048576 bytes". That message signals a buffer overflow, and the remedy is a larger `max_buffer_size`, such as 10MB.

**Comment 2: nothing asks for citations.** Readers cannot verify findings that arrive without links. Citation rules go in `system_prompt`. The Claude Cookbook's prompt asks for source URLs, written as markdown links and gathered in a final "Sources:" list.

**Revised version.** With both comments applied, the code matches the stateful agent in the Cookbook's "one-liner research agent" tutorial:

```python
from claude_agent_sdk import ClaudeAgentOptions, ClaudeSDKClient

MODEL = "claude-opus-5-5"

RESEARCH_SYSTEM_PROMPT = """You are a research agent specialized in AI.
When providing research findings:
- Always include source URLs as citations
- Format citations as markdown links: [Source Title](URL)
- Group sources in a "Sources:" section at the end of your response"""

messages = []
async with ClaudeSDKClient(
    options=ClaudeAgentOptions(
        model=MODEL,
        cwd="research_agent",
        system_prompt=RESEARCH_SYSTEM_PROMPT,
        allowed_tools=["WebSearch", "Read"],
        max_buffer_size=10 * 1024 * 1024,
        setting_sources=[],
    )
) as research_agent:
    await research_agent.query("Analyze the chart in research_agent/projects_claude.png")
    async for msg in research_agent.receive_response():
        messages.append(msg)
```

Three improvements over a one-off query now sit in one place. The client supplies conversation memory, the system prompt supplies citation rules, and the Read tool with the larger buffer supplies multimodal analysis.